**Q: How far can I trust the due dates that the corporate-legal plugin's entity tracker gives me?**

A: Treat them as dates to verify. The entity-compliance skill in Anthropic's claude-for-legal GitHub repository says that its filing deadline reference table is not legal advice and may not reflect current requirements. Its instruction is direct: "Confirm all deadlines before relying on them."

The table reflects publicly available requirements as of the skill's build date, and state filing requirements and due dates can change. The skill says to confirm deadlines with your registered agent or directly with the relevant Secretary of State before relying on them for compliance purposes.